**Code review: a hand-written WIF token request for the Claude API**

A pull request adds this body for `POST /v1/oauth/token`, the Workload Identity Federation (WIF) endpoint that turns an identity provider's JWT into a short-lived Anthropic token. The team's federation rule is enabled for three workspaces.

```json
{
  "grant_type": "urn:ietf:params:oauth:grant-type:jwt-bearer",
  "assertion": "eyJhbGciOiJSUzI1NiIs...",
  "federation_rule_id": "fdrl_...",
  "service_account_id": "svac_...",
  "workspace_id": "default"
}
```

**Blocking: a required field is missing.** The exchange needs `grant_type`, `assertion`, `federation_rule_id` and `organization_id`. The first three are correct: the fixed grant URN, the provider's OIDC JWT and the rule's `fdrl_...` ID. Add `organization_id` with our Anthropic organization's UUID.

**Change requested: `workspace_id`.** Keep the field, because a rule enabled for several workspaces, or for all of them, makes it mandatory. Only a rule with a single enabled workspace lets the server choose for us. The value `default` does resolve to the organization's Default Workspace, but that spelling is deprecated. Replace it with the workspace's `wrkspc_...` ID.

**Question: `service_account_id`.** The pull request description says this field picks the account we act as. The federation rule makes that choice. The field is optional, so either delete it or confirm that it matches the rule's target service account.

**Follow-up on the response handler.** Read `access_token`, which starts with `sk-ant-oat01-`, and send it as `Authorization: Bearer <token>`. Treat `expires_in` as an integer number of seconds until expiry. Expect `token_type` to be `Bearer` every time, and use `scope` to see which OAuth scope the matched rule granted.